`earnings.txt` and `relationships.txt` are structured-text intermediate files in the S&P Global tear-sheet skill, found in the anthropics/financial-services repository. Like the skill's other intermediate files, they hold retrieved data in `/tmp/tear-sheet/` before the document is generated. `earnings.txt` records the quarter, date, key quotes, guidance and key drivers, and it serves Equity Research, IB/M&A and Sales/BD tear sheets. `relationships.txt` lists customers, suppliers, partners and competitors, each with descriptors, and it serves IB/M&A, Corp Dev and Sales/BD tear sheets.